**`app.requestDisplayMode` in MCP app widgets**

`app.requestDisplayMode({ mode })` asks the host to switch an MCP app widget between `"inline"`, `"pip"` and `"fullscreen"`. Anthropic's `build-mcp-app` skill says to check `getHostContext().availableDisplayModes` first and hide the control when the mode isn't offered. The host answers this `@modelcontextprotocol/ext-apps` call by firing `onhostcontextchanged` with a new `displayMode` and new `containerDimensions`, and the widget should re-render at the new size.

```js
if (app.getHostContext()?.availableDisplayModes?.includes("fullscreen")) {
  expandBtn.hidden = false;
  expandBtn.onclick = () => app.requestDisplayMode({ mode: "fullscreen" });
}
```